**A question to ask customers before linking**

"Do your teams share a Claude organization, or does each have its own?" The answer matters because the organization that gets linked is the one the customer chooses on approving the OAuth app. If sales and support share an organization, a single record covers both. If each has a separate organization, the developer needs a record per organization. These records are user profiles, and in the Linked billing beta for the Claude API their mapping should be decided ahead of the first link.